**Q: My MCP app widget shows search results, and I'd love to highlight the words that were searched for. The results alone don't tell me the query, though. Can the widget see what Claude asked the tool for?**

It can, through the `ontoolinput` handler on the `App` class from `@modelcontextprotocol/ext-apps`. The handler has the form `app.ontoolinput = ({ arguments }) => {...}` and fires with the arguments that Claude passed to the tool. The `build-mcp-app` skill in Anthropic's `mcp-server-dev` plugin describes it as useful when the widget needs to know what was asked for, and gives highlighting the search term as its example. The tool's return value reaches the widget separately, through `app.ontoolresult`.